`cannot be redeemed from a sandbox with restricted network access; retry without it` is text included in a 400 error from the Claude API. It appears when a Messages API request tries to redeem a fallback credit from a `limited` cloud sandbox in Claude Managed Agents (beta). Two fixes exist: send the request from outside the sandbox, or retry it without the credit. In best-effort mode the API does not return this error.